**`evaluated_permission` on `agent.custom_tool_use`**

On an `agent.custom_tool_use` event in Claude Managed Agents, `evaluated_permission` tells the client whether to go ahead. The event means the agent invoked a custom tool, one whose result the client provides. Its arrival is not an instruction to execute in every case. The client reads `evaluated_permission` first, and that value shows whether it should run the call and send the result back as `user.custom_tool_result`.